`retry-after`, when a Claude API response includes it, tells the client how many seconds must pass before the request can be sent again. A retry made before that time might fail. The header is not guaranteed on a 429: some 429 responses come without it. The 429 returned when an organization reaches its spend cap, the most it can spend on the API in a calendar month, never carries `retry-after` at all.